The value on the right of the equals sign determines whether one particular argument needs work in a 0.x to 1.x upgrade of the `anthropic` Python SDK. When the value is a raw dict, written `{...}`, the upgrade affects that call. When it is the helper form, written `Model`, the call carries over as it is. The argument in question is `output_format`, and its search results have to be split into those two groups.